**Q: I patched something under `resources/*` in anthropic-sdk-ruby. My understanding is that the generated tests won't catch behaviour bugs, so my test belongs in a hand-written file. Correct?**

Correct. The Anthropic Ruby SDK's generated resource tests only check shapes against the mock API server, so they don't verify what a patch actually does. The repository's CLAUDE.md contributor guide puts behaviour tests for patches in `resources/*` into hand-written files. Its example is `test/anthropic/resources/messages/streaming_test.rb`, together with that file's `beta/` twin.